"We renamed `check_lift` to `get_lift_status` and redeployed our server. What else has to happen?" asks an engineer at a ski resort. Her operations agent runs on Claude Managed Agents (beta, header `managed-agents-2026-04-01`). A self-hosted sandbox worker wraps the resort's private MCP (Model Context Protocol) server as custom tools, meaning tools run by her own code.

Redeploying the server is not enough, because the worker listed its tools only at startup and can't add any to a running session. Two steps follow any change to the server's tools, in this order:

1. Declare the tools again as `custom` tools. Do this on the agent, or on an idle session by updating the agent configuration.
2. Restart the worker so that it lists the current tools.

If the server paginates its tool list, declare every page, and have the worker list those same pages.